**Task budgets on Claude Platform: concept and availability**

An agentic loop is the stretch of work in which Claude thinks, calls tools, reads tool results and writes output before it waits for the next human response. A task budget tells Claude how many tokens that whole loop may use. Thinking, tool calls, tool results and output are all included in the figure. The budget is advisory: Claude receives a running countdown and relies on it to prioritize work and to finish gracefully as the tokens are consumed.

The countdown arrives as a marker that the server injects throughout the conversation. It states how many tokens remain in the current loop, and it updates when the model generates thinking, tool calls or output, and when it processes tool results.

Task budgets are in beta and need the beta header `task-budgets-2026-03-13`. The beta is offered on the Claude API, Claude Platform on AWS, Claude Models on Google Cloud (both the Anthropic managed and the Google managed offering) and Microsoft Foundry.

These models support the feature:

- Fable: `claude-fable-5-2`, `claude-fable-5-1`, `claude-fable-5`
- Mythos: `claude-mythos-5-2`, `claude-mythos-5-1`, `claude-mythos-5`, `claude-mythos-preview`
- Opus: `claude-opus-5-6`, `claude-opus-5-5`, `claude-opus-5`, `claude-opus-4-8`, `claude-opus-4-7`
- Sonnet: `claude-sonnet-5-6`, `claude-sonnet-5-5`
- Haiku: `claude-haiku-5-5`

A task budget works alongside the effort parameter. Effort governs how thoroughly Claude reasons about each step, whereas the budget caps the total work across the loop.